**If both Anthropic environment variables exist, the bearer token wins, right?**

*Our PHP container has always had `ANTHROPIC_API_KEY` baked in. I'm adding `ANTHROPIC_AUTH_TOKEN` for the customer-owned storage calls.*

It's the other way around. With both variables present, the Anthropic SDK for PHP sends the API key, and the SDKs for other languages do the same. Customer-owned storage in Enterprise Frontier Safeguards (EFS, in beta) is managed through the Admin API with an access token that has the `org:admin` scope, so the key has to be out of the environment when these calls run:

```bash
export ANTHROPIC_AUTH_TOKEN="<your org:admin access token>"
unset ANTHROPIC_API_KEY
```

Once only `ANTHROPIC_AUTH_TOKEN` is set, the SDK sends that token as your credential.